**`start_block_index` and `end_block_index` as slice bounds**

`start_block_index` and `end_block_index` can be dropped unchanged into a Python slice of the cited search result's `content` array. In a `search_result_location` citation from the Claude Messages API, the start counts from 0 and is included, while the end is excluded. The citation's `cited_text` equals the contents of that slice joined together.

```python
start = citation["start_block_index"]
end = citation["end_block_index"]
cited_blocks = search_result["content"][start:end]
# cited_text is the text of cited_blocks, joined together
```